A client service associate supports three financial advisors and spends part of each day looking up people in the firm's client base. He has heard that Claude can be connected to client data and wants to know which tools deal with the client records themselves.

In Zocks, a Claude marketplace plugin that connects Claude to the client data financial advisors rely on, two of the eight listed tools carry the `contacts` prefix:

```
contacts_search_contacts
contacts_get_contact_details
```

Going by their names, `contacts_search_contacts` is for searching contacts and `contacts_get_contact_details` is for getting a contact's details. The Zocks listing gives the tool names without parameters or further description. Its other six tools begin with `meetings` or `ai_results`, so these two are the ones that match his lookup work.